**100 pages and 20MB: where Claude Code showed these limits**

The values 100 pages and 20MB were the actual limits that Claude Code started displaying on February 4, 2026. A user who ran into a size problem could read the real numbers directly. Claude Code 2.1.31 put these figures into its error messages for PDFs and for request size.